A regional manager at a chain of garden centers needs to open several seasonal jobs and later tell the owners how hiring went. She already keeps her hiring in Breezy and would rather describe what she needs in a conversation than click through each step herself.

Breezy HR MCP, a plugin listed on the Claude marketplace, is meant for this kind of work. It connects Claude to Breezy to manage a hiring workflow, and its listing describes that workflow as running "from job creation to reporting on hiring activity." That span covers both ends of her task: creating the jobs at the start and reporting on activity afterward. The listing sums up the aim as "Turn a conversation with Claude into actual work." To get started, she would open the Breezy HR MCP listing and use its "Add to Claude" link.